The APIs open to a Zoom App depend on where in Zoom it is running. In the meeting sidebar, the most common place, it has the full meeting APIs. On the Home tab of the main client panel it gets no meeting context APIs, and in the webinar sidebar a host or panelist has both meeting and webinar APIs. The Zoom plugin's zoom-apps-sdk skill names these three Zoom Apps SDK contexts `inMeeting`, `inMainClient` and `inWebinar`. An app learns which one applies by reading `configResponse.runningContext` from the result of `zoomSdk.config()`.